**Managed Agents changes in Anthropic Java SDK 2.62.0**

Version 2.62.0 of the Anthropic Java SDK, released 2026-09-10, carried two additions for Managed Agents. One was auto mode tool permissions. The other concerned GitHub repositories mounted in Managed Agents sessions: the release supported mounting a public repository without an `authorization_token`. That support was stated for public repositories.